A ski resort's guest concierge has a PHP website, a C# lift-ticket service and a Python test harness. All three keep the last exchange after a long chat is summarized, and the team wants one note on how to make the server discard stale reasoning.

The setting belongs in the thinking block binding settings, takes the value `"drop_block"`, and requires the `thinking-binding-controls-2026-08-01` beta header. Its spelling depends on the SDK:

| Language | Name |
| --- | --- |
| Base name | `prefix_mismatch_behavior` |
| Java, PHP | `prefixMismatchBehavior` |
| C#, Go | `PrefixMismatchBehavior` |

It matters with threshold compaction, the beta Messages API feature that summarizes older context. On models with preserved thinking, old thinking blocks fail the prefix check once a summary replaces the history, which can cause a 400 error. On Claude Sonnet 5.5 and Claude Haiku 5.5, the setting works only with `thinking: {"type": "adaptive"}`; otherwise the application must remove the blocks.